**Q: What can Claude Tag actually do with a channel message when auto-replies are on?**

Under **Respond automatically**, the default option for how Claude Tag participates in a channel, it does one of five things with each message:

1. Nothing.
2. Offers to help with a concrete next step.
3. Posts a short reply in a thread under the message.
4. Starts a working session in the message's thread, which for an untagged message happens only if someone told Claude to pick up that kind of work.
5. Hands the message off to work already in progress in another thread.

Doing nothing is the usual outcome, especially in a channel where nobody has told Claude which kinds of messages to answer.